Construction-site safety reports at a building contractor are drafted by agents on company-run servers, with model calls going to Microsoft Foundry. The contractor's developer wants to try a Claude model that came out after the server version he installed, and he can't tell which setting should hold it.

For self-hosted Claude Managed Agents, the setting is `model_id_overrides`. It applies when `inference.provider`, the setting that selects where model calls go, is `foundry` (Microsoft Foundry) or `vertex` (Claude Models on Google Cloud (Google managed)). These two providers need the newer model added there, whereas `anthropic` and `bedrock` usually discover it in the provider's model list.

He adds the model to `model_id_overrides` and restarts the servers. If his Foundry account uses the model's Claude API ID, he maps that ID to itself. The agent definition keeps naming the model by its Claude API ID.